A genealogy site stores Claude's family-history summaries together with an identifier for each reply. Its backend reads the Claude API stream over raw HTTP, without an SDK, and the developer looks for the identifier in the final event, where there is nothing to find.

In the raw stream, which is made of Server-Sent Events, the message object comes first. The opening `message_start` event carries it under the `message` key, `id` included. The closing `message_stop` event holds only its own type:

```
event: message_start
data: {"type":"message_start","message":{"id":"msg_...","type":"message",...}}

event: message_stop
data: {"type":"message_stop"}
```

The content events and `message_delta` arrive between these two. The backend should therefore read `message.id` when `message_start` arrives, keep it while the text streams in, and treat `message_stop` purely as the signal that the message is complete and the summary can be saved under that `msg_...` value.